# How to provision Claude Enterprise users with SCIM

SCIM lets an identity provider (IdP) create and update user accounts in Claude Enterprise. An identity team moving Claude Code developers over from Claude Console follows these steps.

1. **Map the groups.** Create or repurpose IdP groups that map users to the Claude Enterprise organization, and enable group mappings so that seats are assigned automatically. If no group mapping is configured, SCIM-provisioned users default to the highest-available seat tier.
2. **Check the seat count first.** The Enterprise organization needs enough purchased seats before the sync runs. Anyone for whom no seat is available is set to "Unassigned" status.
3. **Confirm Claude Code access.** Claude Code must be enabled for the organization in admin settings. Custom roles, the Enterprise form of role-based access control, can scope feature access by group. If your organization scopes features with custom roles or groups, confirm that the developer groups are granted Claude Code.
4. **Run the sync.** Open Organization settings → Organization and access, find Directory sync (SCIM), and click "Sync." A big sync may be slow.
5. **Verify.** Return to Organization settings → Organization and access and confirm that users landed on the correct seat type.

With Microsoft Entra, SCIM changes sync about every 40 minutes. After editing groups, the "Sync" button triggers an on-demand sync so that you do not have to wait for the next cycle.

Custom roles can also delegate specific admin areas, including identity, user management and billing, to someone who does not hold the Owner role.